A `user.define_outcome` event placed in `initial_events` starts an outcome-driven Claude Managed Agents session in a single call. `initial_events` is the array of events processed as the session is created, so there is no need to create the session first and send the outcome event afterward. The event must include a `rubric`, and only one such event may appear in the list. Breaking either rule returns 400.